Having just set up a new iPhone, a nursing student wonders whether he must ask Claude to rebuild his flashcard counter and his reading list tile from scratch.

He doesn't have to. Custom widgets made with Claude for iOS (in beta on the Pro, Max, and Ultra plans) come back when he opens the Claude app after moving to a new device. The same holds after signing in again or reinstalling the app. What he entered, such as counts and list items, is gone.

Two steps may need repeating. He may have to add the widgets to the Home Screen again: touch and hold the Home Screen, tap "Edit," tap "Add Widget," choose Claude, and swipe to Widgets. He may also have to tap "Allow" again for widgets that need access.